**Background agents that keep running in a cloud session**

Background agents carry on after you interrupt Claude in your own cloud session on Claude Code on the web, and halting them is a separate action. The reason is a change to Stop made in version 2.1.359 (January 5, 2027), which limited its effect to Claude's current reply and left background agents untouched.